Nadia, an IT analyst at a travel company, already knows which identity products could anchor centrally managed access to Model Context Protocol (MCP) servers. Her spreadsheet has a gap: she cannot tell which applications ask for the tokens in the first place.

The MCP Enterprise-Managed Authorization extension works with an ID-JAG (Identity Assertion JWT Authorization Grant). An application requests it from the company's identity provider and exchanges it at an authorization server for an access token. The Cross-App Access directory on oauth.net, at https://oauth.net/cross-app-access/, is a list of ID-JAG implementations that also covers requesting applications, which is the column Nadia is missing.

The directory is a community list. Implementations track different revisions of the IETF ID-JAG draft, so she checks each vendor's documentation for the revision it targets. For MCP clients specifically, the MCP client matrix shows current support for the extension.